A machine learning engineer assumes that splitting a calculation into many model calls always makes it more accurate. A colleague points him to a counterexample from EvenUp, which builds AI for personal injury law firms. One EvenUp feature totals what a case is worth on paper, working from records that the pipeline has already extracted and validated. According to Anthropic's case study, a single Opus pass beat a longer chain on smaller cases, meaning those under 150 pages. It lifted accuracy on past medical expense totals by 14 points. Claude Opus 4.8 is the Opus version that the case study names for EvenUp's deepest reasoning. Two conditions limit the result: it was reported for files under 150 pages, and the inputs had been validated beforehand.